**Is there a way to set limits on how much time I spend with Claude without locking myself out?**

Yes. Claude has two optional controls for this in its settings: break reminders and quiet hours. A break reminder nudges you once you have spent a chosen amount of time with Claude in a day. Quiet hours add light friction during windows you have reserved for something else. You decide whether to enable either one, and neither is a hard lock, so you can always continue past them. Both are in beta on Free, Pro, Max, and Ultra plans. You set them in Claude on the web or Claude Desktop under Settings > Wellbeing, or Settings > Time and focus in the older Settings layout.